# Team memo: ask for the advisor in the prompt

Several of our agents use the Claude API advisor tool (beta, header `anthropic-beta: advisor-tool-2026-03-01`), in which the request's model (the executor) consults a second model (the advisor) for planning. Eight executors reject forced `tool_choice`: Claude Fable 5.2, Mythos 5.2, Fable 5.1, Mythos 5.1, Opus 5.6, Opus 5.5, Sonnet 5.6 and Sonnet 5.5. On these, remove the forcing and nudge the call in the prompt, for example: "Consult the advisor on your migration plan before you edit any files."

Model and tool fields for our refactoring agent:

```json
{
  "model": "claude-sonnet-5-6",
  "tools": [
    {"type": "advisor_20260301", "name": "advisor", "model": "claude-fable-5-1"}
  ]
}
```

Check the advisor's name when you change executors, because an invalid pair returns `400 invalid_request_error`.

- **Sonnet 5.6 and Sonnet 5.5** take any Fable or Mythos advisor (5, 5.1, 5.2), `claude-opus-5`, `claude-opus-5-5`, `claude-opus-5-6` or `claude-sonnet-5-6`. Sonnet 5.5 alone adds `claude-sonnet-5-5`, and it refuses Opus 4.6, 4.7 and 4.8, Sonnet 5 and Sonnet 4.6 with a 400.
- **Fable 5.1 and Mythos 5.1** have four choices: `claude-fable-5-1`, `claude-mythos-5-1`, `claude-fable-5-2` and `claude-mythos-5-2`.
- **Fable 5.2 and Mythos 5.2** have two, `claude-fable-5-2` and `claude-mythos-5-2`. The advisor in the snippet above would return a 400 there.

To confirm that a nudge worked, look for an `advisor_tool_result` block in the response. Do not expect to read the advice. All eight executors, along with Claude Opus 5, Fable 5 and Mythos 5, accept only encrypting advisors, so a successful consultation has `advisor_redacted_result` content.